**I keep seeing note apps bolt on AI features. What problem was Notability actually trying to solve when it built Notability Learn?**

Notes that nobody reopens. Matt Todd, Senior Engineer at Notability, put it this way: "Most notes students take are one touch: they create them and never view them again." Notability Learn, the app's AI study layer built on Claude, was meant to give students exam prep that requires nothing to assemble or organize beyond the notes they already have. Marc Provost, Notability's Chief Product Officer, compared it to "a personal trainer" and said the team "wanted to make it easier for students to get ready for exams by removing as much friction as possible."